One to two pages, with no strict length convention and readability ranked above compression, is the default format that the S&P Global plugin's tear-sheet skill sets for its sales audience. Numbers take a supporting role in such a document, since the financials are reduced to the company's scale and trajectory, and the result should feel like a briefing memo rather than a sheet of data. The skill describes this company briefing, the Sales / Business Development tear sheet, as more narrative-driven than any of its other types.